**My parser threw on a `session.updated` event from Claude Managed Agents because most of the session fields were missing. Malformed payload?**

The payload is working as designed. `session.updated` fires when a session update changes at least one field, and it carries only the fields that changed. It is a partial record, so validating it against a schema for the whole session will fail.

Make every session field optional when parsing this event, and merge what arrives into the state you already hold. Take care to separate an absent field from a null one. An absent field was not changed by that update. A field that is present with a null value is a real change: removing a session's budget, for example, produces an event that carries `budget: null`.